**Q: Which FINRA rule does the Claude for Financial Advisors checklist use for retail communications, and what does it require?**

A: FINRA Rule 2210. The SEC compliance checklist in Anthropic's Claude for Financial Advisors plugin lists it for broker-dealer activity, including that of dual registrants, which are firms registered as both an investment adviser and a broker-dealer. In the checklist's summary, a snapshot as of July 2026, the rule requires retail communications to be fair and balanced, with no exaggerated, unwarranted or misleading claims. It also sets principal approval and filing requirements, which apply to certain categories of communication.